**Questions and answers: RBAC groups, members and role permissions in the Anthropic Python SDK**

RBAC stands for role-based access control. Every method named here is a beta method under `client.beta.organization`.

*Which call makes a new group?*
`client.beta.organization.rbac_groups.create(**params)` does. The request is POST /v1/organizations/rbac_groups, and the response type is `BetaRBACGroup`.

*What does a GET on /v1/organizations/rbac_groups correspond to?*
That is `rbac_groups.list(**params)`, which lists the groups as `SyncPageCursor[BetaRBACGroup]`.

*Is a member put into a group with `members.create`?*
The method is named `add`. `rbac_groups.members.add(rbac_group_id, **params)` sends POST /v1/organizations/rbac_groups/{rbac_group_id}/members and hands back a `BetaRBACGroupMember`.

*How are a group's current members found?*
`rbac_groups.members.list(rbac_group_id, **params)` reads that same members path with GET. Its return type is `SyncPageCursor[BetaRBACGroupMember]`.

*Where are permissions listed?*
They are listed per role, through the `permissions` resource of `rbac_roles`. `client.beta.organization.rbac_roles.permissions.list(rbac_role_id, **params)` needs a role ID, calls GET /v1/organizations/rbac_roles/{rbac_role_id}/permissions, and returns `SyncPageCursor[BetaRBACRolePermission]`.

*What do these calls look like together?*
Here `client` is an SDK client, and `group_params` and `member_params` hold request parameters.

```python
groups = client.beta.organization.rbac_groups
group = groups.create(**group_params)
all_groups = groups.list()
member = groups.members.add(rbac_group_id, **member_params)
members = groups.members.list(rbac_group_id)
permissions = client.beta.organization.rbac_roles.permissions.list(rbac_role_id)
```